Nobody is awake when Gustavo's report-building agent runs at 3 a.m. If the agent attempts something that would need a person's approval, he wants a plain refusal. So far he has kept a stub callback whose only job is to say no.

The TypeScript Agent SDK has a direct switch. The `query()` option `permissionPrompts` decides who answers permission prompts and requires Claude Code v2.1.259 or later. Its default, `'host'`, routes prompts to the application's `canUseTool` callback or to the MCP tool named in `permissionPromptToolName`. The other value, `'none'`, denies the calls that would have prompted.

```typescript
import { query } from "@anthropic-ai/claude-agent-sdk";

for await (const message of query({
  prompt: "Build the nightly report",
  options: { permissionPrompts: "none" },
})) {
  console.log(message);
}
```

Because the SDK version tracks the bundled Claude Code version, Gustavo needs an SDK release with patch number 259 or later.